**Q: Invoice total vs. "Amount due" on Claude Pro: which one actually hit my card?**

"Amount due" is the figure that was charged. On invoices for Claude Pro, Max, and Ultra plans purchased on the web, it equals the invoice total minus any applied balance, and it is what Anthropic charged to your payment method. An applied balance is credit that was already on your account and was used to pay some or all of the invoice. When your invoice has an "Applied balance" line, the amount due is lower than the total by that amount, so compare the amount due, and not the total, with the charge on your payment method.